Sampling parameters, namely `temperature`, `top_p` and `top_k`, have no place in a Claude Opus 5.6 request. Including them in a Messages API call to `claude-opus-5-6` can return a 400 error. The rule is the same whichever model the code is migrating from. This Python request omits all three:

```python
client.messages.create(
    model="claude-opus-5-6",
    max_tokens=4096,
    messages=[{"role": "user", "content": "Suggest a name for a hiking app"}],
    output_config={"effort": "medium"},
)
```